**Four kinds of writing in anthropic-sdk-ruby, compared**

The CLAUDE.md guide of Anthropic's Ruby SDK repository gives each kind of text its own job and limits. YARD is the comment format that carries tags such as `@param` and `@return`.

| Place | What belongs there | What doesn't |
|---|---|---|
| Comments and YARD | The non-obvious: an invariant, a wire-format reason, the admission rule for a lookup table | Restating the code or narrating its history |
| Param docs | The form "Defaults to `ENV["…"]`, otherwise …" | Internal mechanics |
| `README.md` | Installation, a first request, the requirements and one link to the docs site | Documentation, links to individual docs pages, links to Markdown guides in the repository |
| Commit messages | Conventional Commits: `feat(scope):`, `fix(scope):`, `chore`, `docs`, and the hidden `test` and `ci` | A `!` or `BREAKING CHANGE:` footer added without a maintainer's call |

Over-documenting the obvious counts as a review finding. Product names in prose follow the public docs, but a rebrand never changes identifiers, env vars or error strings. Documentation itself lives on platform.claude.com/docs. Commits feed release-please and the changelog, and a breaking marker cuts a major version, so compatibility impact is described in the PR instead.

YARD examples follow the quoting rule that applies to code: double quotes, unless the string contains them, in which case `'{"a": 1}'` beats escapes. Rubocop settles most other formatting. The remaining manual points are parentheses on calls with arguments inside methods and blocks, `alias_method`, bracketed symbol arrays, `_1`/`_2` block params, and fencing an intentional `Type === value` with `rubocop:disable Style/CaseEquality` so that autocorrect doesn't rewrite it as `is_a?`.